Several times a day, Yuki sees the same complaint in Claude Code about the analysis tool her research lab's MCP server provides:

```text
MCP tool "security_scan" on server "my_server" answered without its text, which happens when a result is too large, so this hook gave no verdict. If this keeps happening, the tool must send a smaller answer.
```

The message comes from her MCP tool hook, a hook of `"type": "mcp_tool"` that calls a server's tool automatically. Claude Code couldn't read the answer, so the check decided nothing. The remedy for a recurring error is a smaller answer, and there are two routes. If Yuki can edit the server, she makes the tool return less data. Otherwise she adjusts the hook: she points `tool` at a different tool or changes the arguments in `input`, for example passing a single file through `"${tool_input.file_path}"` if the tool accepts a path.